The `/ip-legal:customize` skill, part of the ip-legal plugin in Anthropic's claude-for-legal repository, tells Claude to begin by reading two files: the plugin config and the shared company profile one level up.

```
~/.claude/plugins/config/claude-for-legal/ip-legal/CLAUDE.md
~/.claude/plugins/config/claude-for-legal/company-profile.md
```

If the plugin config is missing or still holds `[PLACEHOLDER]` values, Claude is instructed to say that setup has not been run and to send the user to `/ip-legal:cold-start-interview` first. The reason given is that customize adjusts a profile the user already has.